**When you have to hand-write the retry for a Claude refusal**

A PHP application calling Claude through Microsoft Foundry or through Amazon Bedrock's `bedrock-mantle` client needs its own code to resend a refused request to another model. Neither client exposes the beta namespace, and Create a Message calls in that namespace are the only ones that get automatic retries. Rust SDK users and `ant` CLI users have no built-in retry component at all. The piece unavailable in these cases is the beta client-side refusal fallback middleware.